**Worked example: two Linux projects and one Claude Code sandbox setting**

A developer uses the Claude Code CLI (its command-line interface) on Linux with the sandbox switched on, so commands run under the sandbox's restrictions. She has two kinds of work, and she reads in Anthropic's Claude Code changelog that a new setting lets sandboxed commands on Linux create user namespaces. The announcement says that Chromium can now run inside the sandbox as a result. The setting is named `sandbox.allowNestedUserNamespaces`.

*First case: a web project tested in Chromium.* Tools like Chromium need user namespaces to run, so these tests are a case the setting addresses. She sets it to `true`, and she can keep the sandbox on while testing in the browser. She also takes account of what Anthropic says she gives up. Code from a sandboxed command can end up running outside the sandbox, so she does not rely on any sandbox restriction while the setting is on.

*Second case: a project with no browser tests.* None of the tools here needs user namespaces. Enabling the setting would bring the risk of code running outside the sandbox with no matching benefit. Anthropic advises turning the setting on only where it is needed, so she works on this project with it off.

The same developer reaches opposite choices because only the first project runs a tool that requires user namespaces.